**Troubleshooting: a claude.ai connector shows `session token rejected` in Claude Code**

*Symptom.* A request to a claude.ai connector fails. In the `/mcp` panel the connector is listed as `session token rejected`, and its detail view says:

```text
claude.ai rejected the session token. Run /login, then reconnect.
```

*Cause.* The token that claude.ai refused comes from your Claude Code login. The connector has a separate authorization in claude.ai, and that authorization isn't what failed, so repeating it changes nothing.

*Fix.* The order of the steps matters.

1. Run `/login` and sign in again.
2. Reconnect the connector from the `/mcp` panel, or type `/mcp reconnect <server>`.

If you reconnect before step 1, the connector stays in the rejected state. The two reconnect routes describe that outcome differently. The panel's **Reconnect** option tells you `your claude.ai session token was rejected`. The typed `/mcp reconnect <server>` command reports success although the token is still being refused, so its message doesn't show that the problem is fixed.

*Older versions.* Before v2.1.222, Claude Code labeled a connector in this state as needing authentication. That label sent people into the connector's authorization flow, and finishing the flow didn't clear the state.

*A related login error.* `/login` is also the remedy for this message:

```text
OAuth token does not meet scope requirement: user:profile
```

Here the saved token was issued before a permission scope existed that a newer feature depends on. Running `/login` obtains a token with the current scopes, and you can do it without logging out first.